A leaner agent run on the Claude API has recognizable signs: tool calls are merged and fewer in number, the introductory text shrinks, and confirmations become brief. Those are the effects of moving toward token efficiency and away from thoroughness. The control responsible is effort, set through `output_config: {effort: ...}` on models that support it, where lower values produce this behavior and `medium` often strikes a favorable balance.